`Anthropic.APIError` is the base class that all typed error classes in the Claude TypeScript SDK extend, and it carries a typed `status` field. Since a subclass instance such as `Anthropic.RateLimitError` is also an instance of `Anthropic.APIError`, order matters in a chain of `instanceof` tests. Work from the most specific class to the least specific, leaving the base class for the end.

```typescript
if (error instanceof Anthropic.RateLimitError) {
  console.error("Rate limited - retry later");
} else if (error instanceof Anthropic.APIError) {
  console.error(`API error ${error.status}:`, error.message);
}
```